Delegation can look like a tool call, which tempts developers to declare subagents as entries in `tools[]`; it can also look like a per-run option to pass to `sessions.create()`. Neither location is correct in the Claude Managed Agents beta. The coordinator receives its delegation tools automatically, and the list of agents it may call on is declared on the agent itself, in the top-level field named `multiagent`.